Two neighbors have asked Nadia, who chairs a tenants' association, for the details of the electrician she trusts. She wants to send both of them the contact and check exactly which details go out.

The share-person skill in the Bondery plugin for Claude emails a contact card to one or more people, so both neighbors can receive it. Bondery is a personal relationship manager, and its marketplace listing sets out the order of steps. The skill first previews the fields, meaning the details on the card. It then waits for the user to confirm both the recipients and the fields. Nadia would see the electrician's details and confirm them, along with the two recipients, before the email is sent. The share-person skill needs Full access.